Anthropic's Admin API for project tags is directed at IT teams and admins in Claude Enterprise organizations, particularly those that charge Claude spend back to cost centers or client-matter numbers. It allows such an organization's own systems to tag claude.ai projects, so nobody has to apply the tags by hand. Announced on Dec 10, 2026, it is in beta and limited to eligible Claude Enterprise organizations.